**Is it fine to send the same release notes text on every build?**

*Our Plugins API uploads all say "automated build" in `release_notes`. A colleague called that a mistake. I thought the field was cosmetic.*

Your colleague has a point. After an upload to Claude Platform's Plugins API fails, you need to tell whether a stored version came from you. The first test is whether `created_by` is an `api_actor` with your key's `api_key_id`. When you don't know that ID, or several runs share the key, you also compare the version's `release_notes` with what you uploaded.

Identical text on every build makes that comparison useless, so give each build its own value, such as "build 412". Whenever you cannot tell, treat the version as not yours.